When an employee under a litigation hold cannot tell whether a document is covered, the instruction is to err on the side of preserving it. The same employee is told not to delete, modify, destroy or dispose of anything potentially responsive, and not to auto-delete or "Inbox Zero" email or messaging. These directions come from the default hold notice template that the legal-hold skill uses in the litigation-legal plugin of Anthropic's claude-for-legal repository.